Priya, a backend developer, spent an afternoon with Claude Code tracking down a flaky test. Her teammate asked how she found the cause, so she started pasting chunks of the conversation into a message, losing the formatting and skipping steps along the way.

Claude Code lets her send a link instead. A cloud session or a Remote Control session can be shared with a link so that other people can read the conversation, including Claude's tool calls and their results. Priya selects **Share** at the top of the session, picks the visibility her plan offers (**Team** or **Public**), and copies the link. She should read through the session first, since recipients see everything so far.

Sharing an ordinary claude.ai chat is a separate feature. If the conversation had been a chat rather than a Claude Code session, she would use chat sharing.